A refund that cannot be given and a free remedy that can: both findings come from reading two documents before writing a word to the customer. In an invented case, the refund policy rules out a return on a fourteen-month-old stand mixer, while a help-centre article reveals manufacturer coverage for motor and gearbox failure, with the business filing the claim on the customer's behalf. Anthropic's Small Business plugin treats this reading as the deciding step, the policy check, in the `deny-refund-request.md` example of its ticket-deflector skill.